In "Building with MCP and Claude Code: Sentry's 0 to 1 Story," an on-demand webinar on claude.com, Sentry co-founder David Cramer gives a firsthand account of how his company adopted Model Context Protocol (MCP) and Claude Code. His walkthrough runs from initial exploration to production deployment. It covers Sentry's decision-making process, technical architecture choices and team adoption strategies, along with the obstacles the team faced and the measurable impact on productivity and code quality.